**It's literally the same GitHub repo as in my settings. I pasted its `https://github.com/` URL, and Claude Code still says the marketplace source doesn't match. How can that be?**

Pointing at the same repository isn't enough. When Claude Code compares the source you gave with the marketplace's `extraKnownMarketplaces` entry, which is its declaration in user or managed settings, the two match only when they have the same type and the same value in every field.

Claude Code records an `https://github.com/` URL as a `git` source, so it counts as different from an entry whose type is `github`. An entry that sets a `ref` you didn't pass also counts as different. Type the source the way the entry writes it, including any `ref`.